The Claude Platform Compliance API, which gives admins programmatic access to audit logs, takes three steps to start using. An organization first contacts its Anthropic account team to have the API enabled. Once it is enabled, the organization creates an admin API key. That key is then used to query the activity feed endpoint, which serves the log of security-relevant events. Anthropic laid out these steps on March 30, 2026.